`client.messages().create_stream(params).accumulate().await?` opens an accumulating stream in the Claude API Rust SDK, meaning a stream that also builds the final message. The caller does not have to read any events from it. Awaiting `final_message()` right away returns one complete Claude message, and this works with a large `max_tokens`. It avoids the failure of `create()`, which under the default timeout stops before sending when `max_tokens` is above 21,333.

```rust
let params = params.max_tokens(64000);
let mut stream = client.messages().create_stream(params).accumulate().await?;
let message = stream.final_message().await?;
```